**`async` and `asyncRewake` hooks in an idle Claude Code session**

An async hook in Claude Code is a command hook configured with `"async": true`, so it runs in the background while Claude keeps working. If the hook finishes while the session is idle, its JSON response is held until the user next interacts with the session. A hook run with `asyncRewake` behaves differently in one case: when it exits with code 2, it wakes the idle session immediately instead of waiting for the user.

```json
{
  "type": "command",
  "command": "/path/to/run-tests.sh",
  "async": true
}
```